# Reference card: the `thinking-binding-controls-2026-08-01` beta header on Claude Fable 5.2

Thinking blocks from Claude Fable 5.2 can become unusable because the conversation before them changed or because a different model receives them. This Messages API beta header helps with both cases, in different ways.

| | Earlier content changed | Model can't read the block |
|---|---|---|
| Trigger | `system`, `tools` or prior messages edited, then the block sent back | Router switch, client-side retry or classifier refusal fallback |
| Default result | 400 error | Block dropped, request succeeds |
| With the header | `prefix_mismatch_behavior` can be `"drop_block"` | `input_transformations` reports each drop |

**Prefix check.** Every `thinking` block on Claude Fable 5.2 is valid only against the `system` prompt, `tools` and messages that preceded it. A failed check gives a 400 error, and sending the identical body again fails the same way. Conversations whose history is managed by Claude Code, claude.ai, Claude Managed Agents or the Claude Agent SDK need no change.

**`prefix_mismatch_behavior`.** The default is `"error"`. Keep it in production if a mismatch could only come from a bug in your code. With the header, `"drop_block"` discards the affected blocks and proceeds without their reasoning. Use it only while repairing the edit, because dropped blocks can raise output tokens.

**Model switches.** When a conversation leaves Claude Fable 5.2, blocks the new model can't read are dropped, and those input tokens aren't billed. With the header, each one is listed under `input_transformations` with `reason: "model_binding_mismatch"`.

**Direction matters.** Claude Fable 5 can't read Claude Fable 5.2's blocks, so a move back to `claude-fable-5` loses that reasoning. A move from `claude-fable-5` to `claude-fable-5-2` keeps it, since Claude Fable 5.2 reads Claude Fable 5's blocks.